**Self-test: scripting a link-status lookup for a Claude Platform OAuth app**

A developer writes a shell script that reports whether one customer is linked to an app that uses linked billing. Answer each question before reading on.

```bash
curl "https://api.anthropic.com/v1/user_profiles/uprof_01HV9Z?oauth_app_id=clid_01ABcDeFgHiJkLmNoPqRsTuV" \
  -H "authorization: Bearer $ANTHROPIC_AUTH_TOKEN" \
  -H "anthropic-version: 2026-10-21" \
  -H "anthropic-beta: user-profiles-search-2026-08-30"
```

**1. Why does the script use cURL when the rest of the service uses the Anthropic SDK?**
The check needs the app's client ID in `oauth_app_id`, and the SDK doesn't send that parameter.

**2. Who is the caller, and which beta header is sent?**
`GET /v1/user_profiles/{id}` is called as the app's operator service account, with `user-profiles-search-2026-08-30`.

**3. The developer wants to export `ANTHROPIC_AUTH_TOKEN` for every process on the machine. What is the objection?**
The variable holds the service account's access token. The SDK and CLI would use it in place of Workload Identity Federation, so it belongs only where cURL runs.

**4. The script counts entries in `oauth_connections.data`. When can the count be short?**
The list of the user profile's connections to the app stops at 100. The response sets `truncated` when it might be incomplete, and the list is present for any status.

**5. Can the script be written once and assumed stable?**
No. Claude Platform OAuth is a Beta Service, so endpoints, parameters and behavior can change during the beta. It is prerelease software under your agreement with Anthropic, such as the Commercial Terms of Service, plus the Service Specific Terms, and it might not be suitable for production use.